The check `if message.stop_reason == "refusal":` detects that Claude declined a request, and it appears in both Python versions of the classifier in Anthropic's ticket routing guide for the Claude API. What follows the check differs. The deployed version raises a `RuntimeError`, because a declined response has no complete text to parse. The evaluation version counts the ticket as a wrong classification, so the run moves on to the next test case.

```python
# Deployment
if message.stop_reason == "refusal":
    raise RuntimeError("Claude declined to classify this ticket.")

# Evaluation
if message.stop_reason == "refusal":
    return "", "", False, usage
```